Consider two services that retry Claude refusals on a second model using the fallback credit beta of the Messages API. The first has error handling that steps down through simpler retries, so it wants to know when a token is rejected. It passes the token as a plain string and catches the resulting 400 error. The second is a chat backend that must reply even at full price. It sends the Python value below as `fallback_credit_token`, selecting the `best_effort` mode:

```python
{"token": token, "mode": "best_effort"}
```